**If Pendo already offers an MCP, the skills are just an optional extra that doesn't matter much, correct?**

Pendo found otherwise. Zain Lakhani, its Chief AI Officer, said the company found that skills "are really important, because otherwise you're kind of guessing on how to use the MCP effectively." Pendo's MCP is the interface developers call from Claude Code to have Novus, its usability product, research an issue, and in Lakhani's account the skills remove the guesswork from using it. He also said where this usage happens: over 90% of Pendo customers who use the MCP and skills are using them inside Claude Code.